**Q: I ran `claude --permission-mode auto` through our gateway, and the Auto mode server row in `/status` said `Enabled` before my first prompt and after the reply. The shell command ran too. So the gateway is fully in the clear, right?**

Partly. That result shows your gateway is returning `safeguard_results`, the response field for Claude Code auto mode's server-side checks. Two things remain unproven. First, the test exercises only streamed responses, so you have to examine separately how the gateway handles the same fields in non-streaming responses. Second, it doesn't confirm that tool-use IDs come through intact. For that, take a logged request from the session and compare it, along with its response, on both sides of the gateway.